**One login error message for two causes**

An unknown email and a wrong password are expected to produce the same text, "Invalid credentials", in the sample authentication tests from Anthropic's guide "Scaling agentic coding across your organization". Both cases raise `AuthenticationError`. Registration problems use a different exception: the email `"invalid-email"` or the password `"123"` should trigger `ValidationError`, the latter with "Password must be at least 8 characters".

```python
with pytest.raises(AuthenticationError) as exc_info:
    auth_system.login("user@example.com", "wrong_password")
assert "Invalid credentials" in str(exc_info.value)
```